A developer is checking Claude's work on a membership form that has no fillable fields. Most positions came from the extracted structure, but one round checkbox was located by zooming into a page image, so its position is in pixels. The developer wants to know how that pixel position becomes a position on the PDF page.

In the Hybrid Approach of FORMS.md, from the pdf skill in Anthropic's anthropics/skills repository, visually estimated fields must be converted from image coordinates to PDF coordinates:

```
pdf_x = image_x * (pdf_width / image_width)
pdf_y = image_y * (pdf_height / image_height)
```

With a page of `pdf_width` 612 and `pdf_height` 792 rendered at `image_width` 1700 and `image_height` 2200, both ratios are 0.36, so pixel (500, 1000) becomes (180, 360). Fields from structure extraction already use PDF coordinates.